During a code freeze before a festival weekend, the developer of an event-ticketing help bot wonders why its Claude API replies lag. She wants ideas, yet no file may move until Monday.

`/claude-api latency-optimize` distinguishes asking for changes from asking for information. Four kinds of input give no permission to edit the project: the bare subcommand with no text after it, a question, a request for links, and "change nothing".

```
/claude-api latency-optimize why are refund answers slow? change nothing
```

In each of those cases, a change worth making is described as a diff and offered to her for approval, and the files stay untouched. On Monday, wording such as "make it faster" would permit uncommitted edits to the working tree, while commits and billed runs would each still need a separate yes.